During a design review, a security consultant raises a worry about cloud sessions: if a session can edit files in its own container, couldn't it write a settings file that switches off the guard protecting the organization's policy?

Claude Code's `sec-default` mod, which keeps an organization's hooks, settings and rules away from person-installed plugins, accounts for this. In a Cowork cloud session that asks its organization for its managed settings, the mod is seated by default. The only `prependPlugins` list such a session can hold, the list that normally sets which plugins fill the organization's prepend tier, comes from a file in its container. The session can write that file just as well as its environment can. For that reason the list may add a hold but never lift one. A version that omits `sec-default@builtin` leaves the mod seated, so the edit the consultant imagined cannot unseat it.